# Worked Example: Upgrading an Async Order Service to Anthropic Python SDK v1

A small service uses the async client of the Anthropic Python SDK over `aiohttp`. It counts tokens for a structured-output request, then sends a message and logs the request ID. Here is what the move from 0.x to v1 requires.

**Installation and client.** Nothing needs editing. The service still installs with `pip install anthropic[aiohttp]` and still passes `http_client=DefaultAioHttpClient()`. The extra no longer pulls in a separate `httpx_aiohttp` package, since v1 carries it inside the SDK.

**Token counting.** The 0.x code gave `messages.count_tokens()` a raw JSON schema dict through `output_format=`. In v1 that argument accepts only a type, and a dict raises a `TypeError`, just as it does for `messages.stream()` and `beta.messages.stream()`. Either replacement works, where `Order` is the service's model class:

```python
await client.messages.count_tokens(..., output_config={"format": {"type": "json_schema", "schema": {...}}})
await client.messages.count_tokens(..., output_format=Order)
```

**Reading the raw response.** The service calls `.with_raw_response` to reach HTTP headers. That accessor returned `LegacyAPIResponse` in 0.x, whichever client was used. It now returns `AsyncAPIResponse` for async code and `APIResponse` for sync code, matching `.with_streaming_response`. Reading the body became asynchronous, so the last line gains an `await`:

```python
response = await client.messages.with_raw_response.create(...)
print(response.headers["request-id"])
message = await response.parse()
```

The header lookup stays ordinary attribute access. `read()`, `text()` and `json()` would need `await` too, whereas a sync client calls `response.parse()` exactly as in 0.x.